**Q: I inherited a repo where someone was tuning a Claude app against an eval. There are folders named `v1`, `v2`, `v3`. What am I looking at?**

Each `vN/` folder is the record of one hill-climbing round, meaning one change to the app followed by a full run of the fixed eval. Expect this inside:

```
vN/
  change.patch              # the diff applied in this round
  skill.md                  # full copy of the artifact after the change
  results.jsonl             # per-case results
  summary.json              # the aggregate
  traces/<id>_rep<k>.json   # one transcript per case and rep
```

`skill.md` is only an example name. That slot holds whatever was being iterated on, such as a system prompt or a skill file. In the trace names, `<id>` identifies the eval case and `<k>` the repetition.